The SSO limitation of the Sentry autofix quickstart (anthropics/claude-quickstarts) arises when a Sentry organization rejects the user-bound MCP OAuth token, through SSO enforcement or a similar policy. It shows up as an `invalid` credential validation, an `mcp_authentication_failed_error` on the first fix, or 403s inside tool results. An org-issued token would work, but it needs `Authorization: Sentry-Bearer`, and the Claude Managed Agents vault can only send `Bearer`. The project's CLAUDE.md tells Claude not to loop on `npm run sentry-login` and to show the user "Known limitations" in the README.